An insurance quoting team suspects an intruder in the Kubernetes cluster where Helm installed its Claude Enterprise MCP tunnel. The engineer begins pulling logs pod by pod and realizes that this will take too long, since the compromise response allows at most 1 minute for the job.

A single loop does it for a Helm install named `mcp-tunnel`:

```bash
for p in false true; do
  (umask 077; kubectl logs -n mcp-tunnel -l app.kubernetes.io/instance=mcp-tunnel --previous=$p \
    --all-containers --prefix --timestamps --tail=-1 --ignore-errors --request-timeout=20s >> ~/tunnel-logs.txt)
done
```

The loop runs twice, once with `--previous=false` and once with `--previous=true`, appending current and previous logs to `~/tunnel-logs.txt`. An install under another name uses that name in place of `mcp-tunnel`, and each further install writes to a different file. The output can hold sensitive data, so it goes to a safe system without delaying the stack shutdown.